**I've used rule-based code scanners for years. Does Checkmarx One on Claude Marketplace drop the rules in favor of AI?**

It keeps them. Checkmarx One pairs rules-based analysis with AI reasoning to find vulnerabilities in code, so the two approaches are used together. Anthropic's description adds that it helps teams prioritize findings and fix them before code ships. The product was among the November 4, 2026 additions to Claude Marketplace, Anthropic's catalog of partner tools and services, in the group of products and agents for securing code and systems.